**Classifier answers in `if` and `reuse` conditions**

A rule's `if`, an override's `if`, and a `reuse` condition in a Claude Approvals policy can each read a classifier's answer. An author's text can steer that answer and lower what the GitHub pull request needs. This rule, added to an enforced root policy file, asks for one person who isn't an author on every path. It has no `if` or `override`, so no classifier's answer changes it.

```yaml
# .claude/approvals.yml
version: 1
rules:
  - purpose: "A change takes one person who isn't an author."
    paths: ["**"]
    nested: inherit
    verdict:
      claude: comments
      seats: [{ count: 1, from: [humans, "!pr/authors"] }]
    advisory: [claude/code_review]
```

Set `nested: inherit` on organization rules you want kept before adding it, since it can replace them.